**Q: Where's the read-only setting for a repo inside a Claude Tag bundle? I need it for one I'm adding today and one that's been there for months.**

As an Owner or Claude Tag admin, open the bundle from the **Bundles** tab under **Claude's access** in **Organization settings > Claude Tag**.

For the new repository, click **Add** under **What's in it**, choose **Repository**, and select it. Select **Read-only** in the menu beside it, then click **Add**.

For the repository the bundle already holds, open the **⋮** menu on its row and select **Read-only**.

The level isn't available for the **Every repository in** option or for repositories on a registered GitHub Enterprise host. It also takes effect only in channels where no other grant gives Claude write access.